**Design note: choosing questions for a Claude survey**

Surveys, a beta feature of Claude Enterprise plans (not usable during the beta by organizations with customer-managed encryption keys, or CMEK), start with four default questions. Admins may add to them or remove them before the survey goes live. The defaults read:

- "What's the most valuable thing you've done with Claude recently? How could you tell the outcome was better than it would have been without Claude?" (text)
- "For the work you described, what (if anything) did Claude change about the time it took?" (multi-select)
- "What's one way you use Claude that a teammate should copy? Describe it so they could start tomorrow: the setup, habit, or way of prompting they wouldn't know to do." (text)
- "If your team lost access to Claude tomorrow, what would break or slow down first?" (text)

Several properties of the experience should shape any edits. A survey takes about 90 seconds, and questions are answered one at a time. A user is shown a given survey only once, and dismissing the card counts as declining.

The readers of the answers matter too. The card displays the organization's name and states that answers go to its admins, not to Anthropic. Anthropic treats surveys as the organization's data and accesses them only as necessary to operate the service.

Three of the defaults invite free text about real work. Regulated customers, including HIPAA customers, should keep regulated data such as PHI (protected health information) out of survey responses.